**The most flexible and most laborious way to grade outputs**

When a prompt evaluation has to judge depth, relevance, conciseness, comprehensiveness or the general quality of a response, one option is to have people read each output and score it by hand. Neither programmatic checks nor review by another AI model is as flexible, but manual review takes a lot of time and is tedious. The Claude with Amazon Bedrock course on Claude Academy calls the people in this role human graders.